**Starting points for common email listeners**

Someone building an email listener that classifies messages, spots urgent mail, clears out newsletters or follows parcels has a reference file for each job in the email-agent demo of Anthropic's claude-agent-sdk-demos repository. Newsletter archiving is shown in `templates/auto-archive.ts`, and package tracking with status extraction in `templates/package-tracker.ts`. Detecting urgent email with AI is covered by `templates/urgent-watcher.ts`. For AI-powered classification there is `templates/ai-classifier.ts`, the recommended template. All four are listed by the demo's listener-creator skill, which tells Claude how to write listener files.